For customers of Claude Models on Google Cloud (Anthropic managed), Google Cloud Support is responsible for the Google Cloud side of the product: the account, access, and billing. Its address is https://cloud.google.com/support. An administrator with a question about the company's Google Cloud account starts there. Claude itself falls outside this scope, so a question about a model, an API error, or a rate limit belongs with Anthropic Support instead.